**Why one group still has a plugin you turned off**

An administrator switches an organization-owned plugin off for the whole Claude Enterprise organization, yet one group keeps using it. That group has its own setting, which wins over the organization-wide value. List the settings with `GET /v1/organizations/plugins/{plugin_id}/installation_settings` and remove or turn off each group entry, sending the writes sequentially. Loading from a Claude Tag Bundle that already contains the plugin is not stopped this way. The approach is reversible: removing the organization-wide setting restores the marketplace default. The Plugins API value to use at both levels is `not_available`.